A member who uses Cowork in Claude Desktop, opens the Code tab of Claude Desktop to work with Claude Code, or runs Claude Code in the terminal can be running a local session, one that doesn't run in the cloud. Those three places are where local sessions happen. Under the HIPAA configuration, a Claude Enterprise organization setting, such sessions carry the name "(local mode)", a term that leaves out the Claude Code extensions for JetBrains and VS Code.